How much code does a webhook handler for Claude Managed Agents (beta) need in order to fetch skills, execute tools, and report results? With the Python, TypeScript, or Go SDK, it needs a single method call per work item. Your handler verifies the delivery and claims items from the self-hosted environment's queue, and the SDK performs those three jobs for each item before returning control. The method to call is `handle_item()` in Python, known as `handleItem()` in TypeScript and `HandleItem()` in Go. Users of Claude Models on Google Cloud (Anthropic managed) write their own worker instead.